# Troubleshooting: Rejected Federation Rule Updates in the Claude API

Federation rules let an external OIDC identity obtain an OAuth access token for a service account. The entries below cover failures of Update Federation Rule (`POST /v1/organizations/federation_rules/{federation_rule_id}`) and the `FederationRule` response fields that relate to each.

**Setting `workspace_id` returns 400.** The `FederationRule` object has three workspace fields: `applies_to_all_workspaces` (a boolean), `workspace_id` (one string) and `workspace_ids` (an array of strings). Sending `workspace_id` is rejected when the rule is enabled for more than one workspace; use the `/federation_rules/{federation_rule_id}/workspaces` sub-resource instead. Setting `applies_to_all_workspaces` to `false` also returns 400 if no workspace would remain enabled.

**A new target returns 400.** The referenced service account must exist in your organization. In the example response, `target` contains `type` set to `"service_account"`, a `service_account_name`, and a `service_account_id` with the `svac_` prefix, `svac_01SDCCSbTxrXDpWc1phhtcfK`. For rules enabled through `workspace_ids` or `applies_to_all_workspaces`, that account must also be a member of the workspace the token is scoped to; it is implicitly a member of the default workspace. Rules with only the legacy `workspace_id` binding do not enforce this.

**The rule needs a different issuer.** The response names the issuer through `issuer_id` and `issuer_name`, but `issuer_id` is immutable, so this endpoint cannot move a rule to another issuer.

**A rename returns 409.** Another rule in the organization already has that name. Pick an unused slug of lowercase letters, digits and hyphens, in the style of the example's `prod-deploy-pipeline`.

**The rule is archived.** Archived rules return 400 on update, so create a new rule.